A promptable offering, in Enterprise Frontier Safeguards (EFS), is one whose end users can send open-ended prompts and get open-ended output. EFS for customer traffic is in beta and sends safety data to a bucket that the company serving Claude, or its customer, holds. The label matters because it affects which customers must be eligible for EFS. For instance, a company that holds the key and bucket itself needs every EFS customer to be eligible when its offering is promptable.